A compliance manager at a physical therapy chain has a week to sign off on a desktop AI rollout. Therapists will upload treatment notes, and a developer also wants to connect an outside scheduling tool. She needs to know whose contract to check under HIPAA.

The rollout is Claude Desktop on third-party (3P), which routes inference through a provider the organization configures. For a HIPAA-compliant deployment on Amazon Bedrock or Google Cloud's Agent Platform, the chain needs a BAA (business associate agreement) in place with its cloud service provider. It should also review any MCP (Model Context Protocol) servers, such as the scheduling connection, for HIPAA compliance before connecting them, since the app transmits user data, prompts, and completions to configured remote MCP servers too.

On Agent Platform, she also checks data sharing: turning it on for a Claude model gives Anthropic access to that model's prompts and responses.